**Disabled organization webhook endpoints**

A disabled organization webhook endpoint (Claude API, beta) receives nothing: Anthropic skips its events and doesn't send them later. Anthropic disables an endpoint on its own in three situations. The endpoint answers with a redirect, meaning a `3xx` status. Its URL resolves to an IP address that isn't public. Or its deliveries keep failing. An organization webhook endpoint is a URL where Anthropic sends events about your organization.